# Questions and answers about AI Fluency for Scientists

**What is it?**
AI Fluency for Scientists is a Claude Academy course, in beta, that teaches an AI-fluent approach to scientific work.

**How long does it take, and is there a badge?**
The full course is 40 lessons over roughly 3 hours. No completion badge is offered.

**Do I need a background in AI?**
No. It is written for working scientists in the life sciences, whether their work is at the bench, computational or clinical, and it assumes no AI experience. Lessons last between 2 and 7 minutes, and the majority are exercises done hands-on in Claude.

**What will I be able to do afterward?**
The course lists three abilities. You can get help analyzing sensitive data while not sharing the data itself. You can ask for answers that show their code, assumptions and sources so that you can check them. You can delegate a complete workflow and test whether its result is trustworthy.

**What does it cover, in order?**
It opens with groundwork: a plan for collaborating with AI and rules about which data you will share. Next come giving AI context and goals, seven good habits that apply to any AI tool, agentic work, finding the edge of Claude's evolving capabilities, and setting your own benchmarks.

**Why learn agentic work when chatting with Claude already helps?**
In a chat, each step waits for your direction, so the AI saves you time only while you are there. Agentic work means handing over the whole workflow, and that section of the course also teaches how to know whether you can rely on the outcome.